**`confirm` sends the decision and stops there (Managed Agents, Python)**

`confirm` is the approval task in the Python reference tool loop for Claude Managed Agents (beta; Python 3.11+, `anthropic` 2.19.0+). It asks the user through your async `approved_by_user` function, passes one `user.tool_confirmation` event to the loop's `send` helper, and ends without executing anything. A separate task runs the custom tool, and only after an `allow` confirmation shows up as processed in the session's events. Confirmations lacking `processed_at` are skipped, since the server can still drop them.

```python
approved = await approved_by_user(call.name, call.input)
await send(
    {
        "type": "user.tool_confirmation",
        "tool_use_id": call.id,
        "result": "allow" if approved else "deny",
    }
)
```